`POST https://api.zoom.us/v2/users/me/meetings` is the call that creates a Zoom meeting, according to the rest-api skill of the Zoom plugin for Claude. The request carries a JSON body with fields such as `topic`, the meeting's title, `type`, a number for the kind of meeting, and `settings`, a nested object of options.

```bash
curl -X POST "https://api.zoom.us/v2/users/me/meetings" \
  -H "Authorization: Bearer ACCESS_TOKEN" \
  -H "Content-Type: application/json" \
  -d '{
    "topic": "Quick Team Sync",
    "type": 1,
    "settings": {
      "join_before_host": false,
      "waiting_room": true,
      "approval_type": 2
    }
  }'
```